An engineer at a pet-boarding marketplace keeps API and proxy variables exported in his everyday shell. He has edited the email settings of a self-hosted Claude Managed Agents server on Docker Compose and needs to restart it cleanly.

His usual shell is the wrong place for that. The restart should run in a terminal where no `ANTHROPIC_`, `CMA_`, `SSL_CERT_` or proxy variables are set, with the same `COMPOSE_FILE` value or `-f` options that originally started the stack. From there:

```bash
docker compose up -d --force-recreate cma-server
docker compose ps cma-server
```

The second command should show `healthy`. When it shows something else, the logs are the place to look:

```bash
docker compose logs migrate cma-server
```

He should keep in mind that restarting fails any risk detection check running at that moment.